Eight communication contexts get their own tone settings in brand guidelines from Tribe AI's Brand Voice plugin for Claude Cowork: internal comms, customer success, social media, follow-up email, enterprise proposal, demo or presentation, discovery calls and cold outreach. What shifts between them is technical depth, energy and formality, while the brand's voice itself holds steady. The plugin's guideline template sets these values out in a table named the Tone-by-Context Matrix.